An engineering director, Malik, overhears a developer explain how to skip the company's pre-edit check in the terminal: sign out, or add a flag at launch. He asks the administrator whether that really works.

It does. The check is a hook, a command delivered from the Enterprise Admin Console that Claude Code 2.1.336 or later runs on the developer's computer. A developer who signs out, or who starts `claude` with `--bare`, uses Claude Code in the terminal without the console's hooks.

The administrator can stop both routes by requiring the sign-in with managed settings. Claude Code then refuses `claude --bare`. It also refuses a session on a cloud provider or a gateway for a developer who isn't signed in. Other ways around the organization's settings exist, so this measure addresses these two routes specifically.